`filepath.Join(outDir, f.ID)` is the local path to use for a file downloaded from a Claude Managed Agents (beta) session with the Anthropic Go SDK. It names the file by its ID and leaves `f.Filename` out, since the agent or the uploader chose that filename. `outDir` is a directory per session, created with `os.MkdirAll`, and `data` holds the downloaded bytes.

```go
outDir := filepath.Join("session_files", session.ID)
if err := os.MkdirAll(outDir, 0o755); err != nil {
    panic(err)
}
if err := os.WriteFile(filepath.Join(outDir, f.ID), data, 0o644); err != nil {
    panic(err)
}
```